Speeding up the build phase with AI agents leaves the surrounding process under strain in three ways. Planning, review/test and deployment continue at human speed, so they become the constraint. Line-by-line manual review, which made sense when a person had written the code, falls behind when most of the diff comes from agents. Governance gets more expensive too, since exceptions keep waiting on weekly or monthly meetings and committees. These three consequences are set out in Anthropic's August 2026 guide to the software development lifecycle, "The AI-native SDLC playbook".